A code-review bot runs several tools per pull request, and its developers added a fake "working..." spinner because the screen shows little in between. They want real narration from Claude Sonnet 5.6.

The thinking configuration's `display` field provides it; the Ruby SDK names it `display_`, and the C# and Go SDKs name it `Display`. By default, `thinking` blocks from Claude Sonnet 5.6 have no text. Setting `display` to `"summarized"` returns reasoning summaries plus progress updates, while `"updates"` returns only update summaries and requires the `thinking-display-updates-2026-08-18` beta header. A Messages API call in the Python SDK:

```python
client.messages.create(
    model="claude-sonnet-5-6",
    max_tokens=16000,
    thinking={"type": "adaptive", "display": "summarized"},
    messages=[{"role": "user", "content": "..."}],
)
```

The interface then renders `text` blocks and non-empty `thinking` blocks in their order of arrival. The prompt can also ask the model for progress updates.